The Safety Case contact for a company that gets Enterprise Frontier Safeguards (EFS) through a platform is the platform itself. This holds even when the company holds its own bucket, reviews its own Safety Cases, and the platform can't respond to them. The Enterprise Frontier Safeguards FAQ isn't a substitute for that role, since it doesn't cover a company that gets EFS through a platform.